**Quick-fix card: four client-side fallback symptoms and the next move for each**

Keep this card nearby when working with client-side fallback, the beta Claude Platform feature whose SDK middleware resends refused requests to models that you have listed.

**"The state's index is out of bounds."** The state object tracks which model answered, and it belongs to a single client. You see this SDK error after the state was also used with a middleware that has more fallback models in its list. Create a distinct state for every client, and go on reusing each one across the requests of its conversation.

**"`fallbacks` isn't supported with the middleware."** A request set the `fallbacks` parameter on a client where the middleware is installed. Decide whether the request needs the parameter. If it does, send it through a client without the middleware. If it doesn't, take `fallbacks` out of the request.

**A 400 error with `thread_fingerprint_mismatch`.** This one arrives on the retry. Resolve it by following client-side fallback's rules for message threads.

**A stream that stops at a refusal with models untried.** The middleware could not continue because it needs a credit token in a stream and this refusal had none. Either repeat the request as a non-streaming call or deal with the refusal in your own application code.